ROUGE scores are an automated way of evaluating summary quality, and the Claude Cookbook guide "Summarization with Claude" (August 7, 2024) classes them as a traditional empirical method. The guide considers them useful and installs the `rouge-score` Python package during setup. It also attaches a warning: ROUGE scores have limitations in capturing nuanced aspects of a summary, such as its coherence, its factual accuracy and its relevance.